**Worked example: reading a research agent's activity logs**

"The one-liner research agent", a Claude Cookbook recipe dated September 12, 2025, uses the Python Claude Agent SDK to build a stateless agent for one-line independent queries, then a stateful agent whose memory supports multi-turn investigations, and finally a production module of reusable research functions for applications. The logs here come from that last stage, whose `send_query()` function prints the agent's activity as it works. The notebook's setup sets `MODEL = "claude-opus-5-5"`, while the calls below specify no model.

**First call**

```python
result1 = await send_query("What is Anthropic? Only do one websearch and be concise")
```

```
🤖 Using: WebSearch()
✓ Tool completed
🤖 Thinking...
```

One `WebSearch()` line means that the built-in web search tool was called once. The limit was written into the prompt as "Only do one websearch and be concise". A separate run asking about the Claude Code SDK carried the same sentence and also logged a single search.

**Second call**

```python
result2 = await send_query(
    "What are some of their products?",
    continue_conversation=True,
)
```

```
🤖 Thinking...
```

No `WebSearch()` line appears. This follow-up continued the conversation about Anthropic, and in the recorded run it triggered no further search, although its prompt said nothing about searching.

**When carried-over context is unwanted**

Continuing a conversation suits questions that depend on each other. Other workloads call for a clean start. At the SDK level, the stateless `query()` function is meant for research questions that stand alone, for unrelated tasks processed in parallel, and for any scenario in which each run requires fresh context.